**Changing your mind about GPU access on a remote-control Mac**

You may have said no to GPU access for Claude Science on an Apple silicon Mac and now need it, or said yes and want it off because GPU-enabled code can leave the sandbox and do anything you can. Remote control setup puts that question to you a single time. To get it back, stop the connection with Ctrl+C, then in a fresh terminal window delete one file:

```bash
rm ~/.claude/state/only-plugins/state/claude-science-mac-gpu.json
```

Reconnect from the same fresh window, give your new answer, accept a restart if offered, and have Claude verify GPU access in a new chat.